**Claude 3 Opus and Claude 3 Haiku at Factory: a comparison**

Factory builds autonomous software engineering systems called Droids. Because those systems required models that could reason through complex problems, plan and make decisions, the company selected the Claude 3 model family. Anthropic's case study on Factory describes two members of that family doing different jobs.

| | Claude 3 Opus | Claude 3 Haiku |
|---|---|---|
| Work Factory assigned to it | Tasks requiring heavy reasoning and complex decision-making | High-volume tasks that still required good reasoning but needed to be very fast |
| Assessment by Factory CTO Eno Reyes | "outperformed comparable models by a fair margin" across a variety of Factory's internally developed software engineering benchmarks | "delivered the most impressive combination of performance and speed in its class" |

Reyes, who is also a Co-Founder of Factory, judged the family as a whole this way: "The Claude 3 model family is best-in-class for agentic engineering tasks."

What he meant by "agentic" can be read from his account of Factory's goal. "We're trying to model human cognition," he said, and he listed what such systems must have:

- planning
- subgoal decomposition
- reflection on failure
- refinement of tasks as they act
- memory, both short-term and long-term
- the ability to retrieve information
- the ability to use tools

He added that "Anthropic and Claude have consistently delivered what we need to get there." According to the case study, combining the two models allowed Factory to build AI systems that could handle the ambiguity and complexity inherent in large-scale software development.